**Decision guide: should you prompt Claude for shorter output?**

Prompting a Claude API application to produce fewer output tokens can lower both cost and waiting time. Four questions settle whether to do it.

**Is the product latency-bound?** If users watch replies stream in, every streamed token is time that they directly perceive. Output tokens are therefore a latency lever as much as a cost lever, and in latency-bound products this kind of prompting moves up the priority list.

**Can replies afford to be shorter?** A brevity cap, meaning an instruction that limits reply length, saves money precisely because replies shrink. That is a trade against reply quality and should not be presented as a free gain. Report how the median reply length changed right next to the cost saving, so that whoever owns the product can judge both.

**What evidence supports the expected gain?** One customer reported reducing output tokens by around 11% with quality unchanged or better. That number is self-reported by a practitioner and did not come from a benchmark, so treat it as a hint and measure on your own eval.

**Does the instruction pay for itself?** A standing directive travels with each request. Charge its tokens at the actual cache-adjusted price and subtract that from the saving. In one measured case a 650-character directive delivered the intended behavior change and merely tied on cost, since the tokens it added offset the tokens it saved.

| Situation | Action |
|---|---|
| Latency-bound product | Raise the priority of output-token prompting |
| Brevity cap under consideration | Show median reply-length change with the saving |
| New standing directive | Keep it for cost reasons only if it nets positive after its own token mass |